December has arrived, and an assistant professor has one study wrapping up, a drive full of old planning files and a vague sense that it is time to think about what comes next. She plans her research with the scientific-problem-selection skill in Anthropic's bio-research plugin. Its complete workflow, Skill 9 (the Meta-Framework), includes a Living Documents Protocol, a maintenance schedule with monthly, quarterly and annual steps.

The annual step has four tasks. She completes a workflow review. She considers new projects with fresh Skill 1 ideation, the stage that generates 2-3 project ideas and selects the most promising. She archives old project documents, and she extracts lessons learned. The monthly and quarterly steps maintain the current project's documents, while the annual step is the one that considers new projects.